**Briefing for in-house counsel: what setup produces and what to run next**

*Subject:* the litigation-legal plugin, GitHub repository anthropics/claude-for-legal, after its `cold-start-interview` skill has been run with the `in-house` role.

*The profile.* Setup ends with a practice profile, a file in the plugin config that records how the user practices. In-house counsel receive the full in-house structure: a Company profile, a Risk calibration section with ASC 450, reserve and board-memo rows, an Outside counsel bench, and a Board/audit committee memo section. Fee structure, retainer and contingency belong to solo practitioners, so Claude omits those sections or marks them N/A.

*The closing message.* The skill words its sign-off differently for each role. In-house users are told that the profile is written and that "Every matter intake will read from it", and they are invited to run `/litigation-legal:matter-intake` on their most live matter. Solo users get a similar invitation, while firm associates are instead asked to verify the pivot fact (the fact the case turns on) and to name the next deadline.

*Bringing matters in.* Matter intake poses a uniform set of questions, creates matter.md and history.md, and adds an entry to the portfolio log. A matter can also begin as an inbound demand: `/litigation-legal:demand-received` analyzes the options, cross-checks the portfolio, and passes the demand to matter intake if it graduates.

*Keeping watch.* `/litigation-legal:portfolio-status` reports risk distribution, upcoming deadlines and stale matters for the active portfolio. When the skill lists the plugin's capabilities, it recommends `/portfolio-status` as the first thing to try, since it takes no input and gives an at-a-glance view. For legal holds, `/litigation-legal:legal-hold` issues or refreshes one by drafting the memo, updating the log and scheduling a refresh.